**Q: Can I show customers their actual Anthropic bill for our app in our dashboard? They're linked through linked billing, so I expected to see what they're charged.**

You can't get that figure. Linked billing, the beta feature in which Anthropic bills a customer's linked Claude Console organization directly, shows you each customer's usage and what it costs your platform. What the customer actually pays is never visible to you.

To see usage, select a customer on the User profiles page in the Claude Console, where "Your spend" covers only what you paid on its behalf. You can also group results by `user_profile_id` in the Usage and Cost Analytics API (beta). There, `amount` is your cost before credits and is 0 for customer-paid requests, while `list_amount` is the cost at list price, whoever pays.